Who is at the keyboard, if anyone? That question settles how the Anthropic Terraform provider signs in, and it came up at a marina whose berth-booking assistant is changed both by a nightly automated job and by its harbor-office developer working from a laptop.

The nightly job is automation, so it uses Workload Identity Federation, where a workload presents an identity token and acts as a service account. The developer runs Terraform personally, so she uses the profile that `ant auth login` creates.

One step precedes either setup: find out which scope the managed resources require. On the Claude API, for instance, a federation rule with the `workspace:developer` scope covers resources inside a workspace, while organization resources call for `org:admin`.